**Settings files that get a mistake during a Claude Code session**

A settings file that gains a mistake in the middle of a session started falling back to its last good version in Claude Code 2.1.359 (January 5, 2027). That earlier version stays in force until the file is fixed. The fallback is partial: the hooks from the last good version keep applying, while its allow rules do not.